**Test users only, returning on a live Linked billing app**

**Test users only** becomes the **Who can link** value again from the moment a live Linked billing app's change goes to review until Anthropic approves it. The Claude Console brings back the **Test users** list with its earlier members, and people can be added or removed. Organizations that are already linked keep their spend cap setting, including a cap above $50 USD or no cap. This is how the Claude Platform OAuth beta behaves.